A chief information officer is drafting next year's technology roadmap. Her staff like Anthropic's commercial business plan, and she wonders whether federal authorization for it is coming and whether she can pencil in a date.

She can record the direction but not a date. Claude Enterprise is not FedRAMP authorized today; FedRAMP is a certification for cloud services. Anthropic says it is pursuing FedRAMP Moderate authorization for Claude Enterprise through the FedRAMP 20x program, and it is listed as "in process" on the FedRAMP Marketplace. Anthropic also says it has no confirmed timeline to share yet. The level being sought is Moderate, while Anthropic's current FedRAMP High options are Claude for Government, Amazon Bedrock in AWS GovCloud and Google Vertex with Assured Workloads. Her roadmap can list Claude Enterprise as in process, with no date attached.